Instead of having one model ask another for hints, a developer of warehouse barcode-scanner firmware considers handing the entire coding job to the hint-giver, Claude Fable 5.1. She needs its solo score.

Anthropic measured this on its internal agentic-coding benchmark, 370 repository tasks graded by the repositories' own tests. On October 7, 2026, the released Claude Fable 5.1 ran alone at `high`, its default effort level on that run, with one attempt per task. It solved 317 of 370 tasks, or 85.7%.

On the same benchmark, Claude Opus 5.5 alone scored 86.6% at its default `medium` effort, and Claude Opus 5.5 at `high` with Claude Fable 5.1 as its advisor scored 90.1%, both over five attempts per task. Since the Fable 5.1 figure is a single run, she should also compare the Claude Platform options on her own tasks.